The `/pre-meeting` skill in Anthropic's Claude for Financial Advisors plugin tells Claude to report anything the run created or renamed in a connected system. The usual item, and often the only one, is the saved portfolio in the analytics platform. The report comes unprompted, just before the closing set of offers, with one short line per write in the advisor's language and not the tool's. Each line names what the item is called and where it lives. Only writes that actually happened are listed, and the report is never softened into asking whether that was alright.